A medical writing manager watches the bioinformatics team trial an AI tool and wants help with her own group's documents. The rollout lead is inclined to make her wait until the trial ends.

Anthropic's Claude Science adoption roadmap advises against the wait. It says adjacent surfaces, meaning other Claude products for neighboring functions, typically come online during the pilot phase. Medical writing and regulatory groups watching the pilot ask for Claude Cowork and the Microsoft 365 add-ins for their document work. Scientific computing asks for Claude Code for the production pipelines that sit downstream of the analysis.

The roadmap's instruction is to run these as parallel tracks rather than gating them on the Claude Science pilot. Following it, the rollout lead would stand up Claude Cowork and Microsoft 365 for the writers while the computational pilot continues.